**Claude Sonnet 5 triage job with and without prompt caching**

Prompt caching lets a Claude API request read repeated context from a cache instead of paying the full input price again. Anthropic tested it directly on Claude Sonnet 5 on August 19, 2026, running its 20-issue triage job three times with caching disabled and three times with it enabled, with `max_tokens` at 700. The average session cost $3.36 USD uncached and $0.57 USD cached, which is 83% less.